Hannah, an Owner of her agency's Claude organization, wrote guidance for Claude in the client-projects Slack channel. A week later she opens the channel's page in Claude Tag admin settings and sees wording she didn't write. She assumed members kept a separate copy of their own.

There is only one set of instructions. The **Channel instructions** field on the channel's page in admin settings (`claude.ai/admin-settings/claude-tag`) and the channel's Configure page, which members open from the **Configure** link under Claude's channel replies, both write to it. An edit made in either place shows up in the other.

A teammate had edited the text from the Configure page. Hannah can revise it from whichever place is handier. Channel members who belong to the Claude organization can edit it unless an admin restricts editing to admins.